The cheapest selection pass, meaning the lowest-cost single eval run seen while a cost search was choosing its winning Claude configuration, is an optimistic basis for a savings claim. A measured migration on a frontier-hard eval shows the size of the gap. Compared with the old-model baseline, that one run read -48%. Averaging new runs of the identical winning configuration gave -43%, five points less. Both figures came from the eval harness's token ledger, and the -43% mean is the one to report.